A wine shop's pairing assistant tries three Claude models in turn when one call fails, and its developer wants every entry in that chain to be usable by an ordinary business account. The shop has never gone through any verification with Anthropic.

One family among the current recommended Claude models carries an access condition. `claude-mythos-5-2`, `claude-mythos-5-1` and `claude-mythos-5` have the status Active, but for verified organizations only. Claude Mythos 5.2, for example, is available to organizations verified through Anthropic's verification programs, such as the Cyber Verification Program.

The current Fable, Opus, Sonnet and Haiku models are listed as Active with no such condition, so the shop's chain draws from those four families:

```python
FALLBACK_CHAIN = ["claude-opus-5-6", "claude-sonnet-5-6", "claude-haiku-5-5"]
```

`claude-fable-5-2` would qualify on this point as well. The three Mythos aliases stay out of the list unless the organization is verified.